**Worked example: following a product discussion with Reddit MCP Buddy**

Suppose an analyst wants to learn how Reddit users talk about electric bicycles. Market research and trend analysis is the first use that the Claude marketplace listing recommends for Reddit MCP Buddy, a plugin that brings Reddit into Claude Desktop. The plugin's listed features support a sequence like this one.

1. **Search broadly.** The analyst begins with a search, since the plugin searches Reddit content across all communities. The results show where the subject comes up.
2. **Browse one community.** After choosing a subreddit (a single Reddit community), the analyst browses it. Any subreddit can be browsed, sorted by hot, new, top or rising.
3. **Open a post.** The plugin gets full post details including comments, so the analyst can read the replies as well as the original post.
4. **Look at an author.** User profile analysis covers karma, which is Reddit's user score, and post history.
5. **Clarify the jargon.** When a comment uses unfamiliar slang, the plugin helps with understanding Reddit culture and terminology.

These steps also touch the other four uses that the listing recommends. Reading comments relates to community sentiment monitoring, searching and browsing to content discovery and curation, profile analysis to user behavior analysis, and sorting by new or rising to real-time discussion tracking.